**The ElevenLabs WebSocket API as the fix for disconnected audio**

The ElevenLabs WebSocket API accepts streaming text input, so a Claude voice assistant can pass text chunks straight to the text-to-speech (TTS) engine as Claude produces them. No sentence buffering is needed. The Claude Cookbook's ElevenLabs voice assistant notebook presents it as the solution to the disconnected-audio problem, in which sentences that are synthesized independently sound unnatural when played one after another.